`/code-review` is the command that Anthropic's Code Review Plugin provides for reviewing a pull request in Claude Code. Its usage form has one optional flag:

```bash
/code-review [--comment]
```

Without the flag, the review is output to the terminal only. Adding `--comment` changes the destination, and the review is posted as a comment on the pull request.